Cancellation of a Claude Pro, Max, or Ultra subscription takes effect at the end of the current billing period, not at the moment of the request. The paid plan remains usable until that period is over. Timing matters for the next payment: the subscription has to be cancelled at least 24 hours before the next billing date to avoid a charge for the following billing period.